**Cleanup walkthrough: trimming needless beta usage from a C# project**

A maintainer inherits a C# project built on the Anthropic SDK in which nearly everything goes through `client.Beta`. She reviews three areas to learn which of them need it.

The first area writes long reports. Its requests use the beta namespace and attach an `output-128k-*` beta header. The project targets `claude-opus-5-6`, and 128k output is native on Claude 4+ models, so neither the header nor the beta namespace is required for it. She deletes the header and moves the call to `client.Messages`, switching to the `MessageCreateParams` type from `Anthropic.Models.Messages` because each client path has its own type of that name.

The second area fills a settings menu with model IDs from a hard-coded list. She replaces the list with the Models API, reached at `client.Models`:

```csharp
var page = await client.Models.List();
await foreach (var m in page.Paginate())
{
    Console.WriteLine(m.ID);
}
```

`List()` hands back a page of models, and `Paginate()` on that page is consumed with `await foreach`. Elsewhere the project already knows which model it wants, so listing would be wasted effort and a single lookup replaces it:

```csharp
var one = await client.Models.Retrieve("claude-opus-5-6");
```

The third area uses Managed Agents, and it stays where it is. Managed Agents is in beta, and the C# SDK exposes it under `client.Beta`: `client.Beta.Agents`, `client.Beta.Sessions`, `client.Beta.Environments` and related namespaces.

After the review, long reports run on `client.Messages`, model discovery runs on `client.Models`, and the Managed Agents code accounts for the `client.Beta` calls that remain.